**Q: My Python script sends one request to the Claude API, runs the tool Claude asks for, sends the result back and prints the answer. Why does everyone say I need a loop?**

That script assumes Claude calls a tool exactly once. Real tasks often take several calls. A calendar agent, for example, might have Claude create one event, read the confirmation your code returns, and then ask to create a second event. A fixed two-request script never runs that second call.

The remedy is called an agentic loop: your code keeps executing the tools Claude requests and feeding back the results, for as long as the response's `stop_reason` is `"tool_use"`. That value means Claude is waiting on a tool result.